A tea importer wants tasting notes for its whole range from one bulk job. The developer's first idea was to paste each product code into the prompt and ask Claude to repeat it, so the answers could be sorted later.

The Message Batches API already has a place for that label. In the Anthropic C# SDK, every request in a batch has two parts. `CustomID` is a string label, such as `"req-1"`. `Params` holds the message parameters, such as `Model`, `MaxTokens` and `Messages`. One entry in the `Requests` list of `BatchCreateParams` reads:

```csharp
new()
{
    CustomID = "tea-oolong-7",
    Params = new()
    {
        Model = "claude-opus-5-6",
        MaxTokens = 1024,
        Messages = [new UserMessageParam { Content = "Write tasting notes for a roasted oolong." }],
    },
},
```

The product code stays out of the prompt and returns as `item.CustomID` when `ResultsStreaming` is read. That label is needed, since results can arrive in any order.